AWS Serverless is a plugin in the Claude plugin marketplace, listed at claude.com/marketplace/plugins/aws-serverless. Its listing describes it in one line: "Design, build, deploy, test, and debug serverless applications with AWS Serverless services." The plugin lets a developer do this work directly from the editor, with Claude taking part in each stage from design through debugging.